With a finished policy on his clipboard, the maker of a board-game rules assistant wants to click through AWS once and end up with a key Claude can use.

This is the console route for customer-managed encryption keys (CMEK), Claude's support for your own AWS KMS key:

1. In the AWS KMS console, switch to the key's region, open **Customer managed keys** and click **Create key**.
2. Configure it as Symmetric, Encrypt and decrypt, origin KMS, Single-Region key.
3. Enter an **Alias** such as `anthropic-cmek`.
4. Select no key administrators.
5. Select no key users, and add nothing under **Other AWS accounts**, since the policy already grants the needed access.
6. At **Edit key policy**, click **Edit** and replace the whole policy with the CMEK policy.
7. On **Review**, click **Finish**.

He then opens the new key and copies its ARN for adding the key in Claude.